**Q: I heard Claude has something made specifically for nonprofits now. What is it, and did actual nonprofits have a hand in it?**

Yes, they did. It is the Claude for Nonprofits plugin, a set of skills and connectors for Claude that was built with about 30 nonprofits. The announcement appeared in a Claude changelog entry titled "Claude for Nonprofits adds a plugin for fundraising, marketing, and hiring." The title names three areas of work, but the plugin covers more than those: board support is included too, along with help setting up Claude with an organization's context and policies.